How does a Claude API developer make certain that a tool gets called and that its inputs conform to the schema? The model comes first: Claude Opus 5.6 and 5.5, Sonnet 5.6 and 5.5, Fable 5.2 and 5.1, and Mythos 5.2 and 5.1 answer forced calls with a 400 error, so an accepting model such as Claude Opus 5 is required. Two settings then work together. The `tool_choice` type is `any`, which requires a call to a tool that Claude picks, and the tool definitions carry `strict: true`, known as strict tool use.